A developer building a sales-operations dashboard wants a chat where staff ask questions about spreadsheets. She needs a list of past conversations and a tidy card for each action the agent takes, and her current code scatters event handling over many components.

The assistant-ui quickstart for Claude Managed Agents (beta) shows a simpler structure. It is a spreadsheet analyst in a chat built from assistant-ui primitives. Sessions, the running agent instances that hold each transcript, serve as the thread list. One reducer turns the session event log, the record of messages exchanged between application and agent, into chat messages and tool cards. Her scattered event handling can therefore live in a single place.

The runnable app is under `managed-agents/assistant-ui` in the `anthropics/claude-quickstarts` GitHub repository, with the agent loop running server-side in the managed session.